# Briefing: Deploying a Zoom Meeting SDK Web App on Apache

**Purpose.** Advanced Zoom web features, such as 1080p video for webinar attendees and virtual backgrounds, require SharedArrayBuffer, an API for shared memory in JavaScript. The API in turn requires cross-origin isolation, which a server establishes with the headers `Cross-Origin-Opener-Policy` (COOP) and `Cross-Origin-Embedder-Policy` (COEP). This briefing draws on the SharedArrayBuffer guide in the Zoom plugin, a partner-built plugin in the anthropics/knowledge-work-plugins repository.

**Configuration.** On Apache, both headers go in `.htaccess`, inside an `<IfModule mod_headers.c>` block. COOP takes the value `same-origin` and COEP takes `require-corp`.

```apache
<IfModule mod_headers.c>
    Header set Cross-Origin-Opener-Policy "same-origin"
    Header set Cross-Origin-Embedder-Policy "require-corp"
</IfModule>
```

**Supported browsers.** The guide lists these versions as having full SharedArrayBuffer support with COOP/COEP:

| Browser | Version |
|---|---|
| Chrome | 92+ |
| Edge | 92+ |
| Firefox | 79+ |
| Safari | 15.2+ |
| iOS Safari | 15.2+ |
| Android Chrome | 92+ |

**An error to watch for.** The message "SharedArrayBuffer is not defined" has two causes according to the guide: the headers were not configured, or the browser has no support for cross-origin isolation. Its fix has three parts:

1. Open the Network tab in DevTools and verify that the headers are being sent.
2. Ensure that ALL responses carry the headers, not just the HTML ones.
3. Check for conflicting headers coming from a CDN or proxy.